`json_summary = None` is how the April 2024 Claude Cookbook recipe "Extracting structured JSON using Claude and tool use" initializes its result variable before scanning `response.content`. The variable changes only when a matching `tool_use` block, Claude's call to the tool, is found. Otherwise the Python code prints a fallback message.

```python
json_summary = None
for content in response.content:
    if content.type == "tool_use" and content.name == "print_summary":
        json_summary = content.input
        break

if json_summary:
    print("JSON Summary:")
    print(json.dumps(json_summary, indent=2))
else:
    print("No JSON summary found in the response.")
```